"How happy the text is" or "how much the text talks about oceans" can be helpful ways to picture a single value in a list of numbers describing some text, but no value actually carries such a label. A developer building semantic search for a Claude RAG (retrieval-augmented generation) system cannot tell which quality a particular value scores, because the features were learned by the embedding model in training and are not interpretable to people. These unlabeled scores together make up a text embedding.